**SEP-3415: one event name per subscription**

SEP-3415, the Model Context Protocol (MCP) Events extension proposal created 2026-10-05, ties each subscription to a single event name. Every subscription has its own cursor, the opaque server-defined value that lets a client resume after a disconnect. A client interested in both `k8s.pod_phase_changed` and `k8s.oom_killed` therefore opens two subscriptions and keeps two cursors. Spanning several event names with one cursor appears only among the SEP's open questions, where it is marked wire-breaking if adopted.